**Attribute mapping panel**

**Attribute mapping** is an advanced panel in both the OIDC (OpenID Connect) and SAML sections of Claude for Government's single sign-on settings. A tenant administrator opens it when the identity provider sends email, first name, or last name under names other than the defaults. With OIDC, the defaults are the standard `email`, `given_name`, and `family_name` claims. With SAML, the email default covers the common attribute names, while the name defaults are `firstName` and `lastName`.